**The `@tool` decorator in the Claude Agent SDK (Python)**

`@tool` is the decorator that the Claude Agent SDK for Python uses to define a tool, meaning a capability that the model can choose to call during a turn. The developer applies `@tool` and describes the tool with Python types. That replaces the JSON Schema a developer writes by hand when defining tools against the raw Messages API, and it is one of the ways the SDK makes tool definition simpler.